Cosens is the name of the connector included in the CoSens plugin for Claude. According to the plugin's marketplace listing, the connector connects to rsi.cosens.ai. It ships alongside the plugin's four skills (document, recall, remember and workflow) and its five hooks, and it is the one connector that the listing shows.